**Postmortem: a research agent on Claude Sonnet 5.5 skipped a user's correction**

*What happened.* In this illustrative incident, an agent built on the Claude Messages API was searching for papers when its user typed "Only include work published after 2020." The final report still listed older papers.

*How the text was delivered.* The harness had wrapped the user's sentence in a `role: "system"` message and appended it straight after the search tool's result.

*Cause.* Claude Sonnet 5.5, like Claude Haiku 5.5, is trained to resist prompt injection arriving through tool results. Either model might regard a system message that sits right after a tool result as untrusted text and disregard it, so that position is unreliable for relaying a user's words.

*Fix.* On these two models the user's input joins the `user` message that carries the results, as a `text` block following the last `tool_result`. Notices written by the application go in a system message after that `user` message:

```json
[
  {
    "role": "user",
    "content": [
      { "type": "tool_result", "tool_use_id": "toolu_01", "content": "14 papers found" },
      { "type": "text", "text": "Only include work published after 2020." }
    ]
  },
  {
    "role": "system",
    "clear_at": "next_user_message",
    "content": "Request independent reads in one turn."
  }
]
```

A notice and the user's words must never be combined in one block.

*Follow-up.* The reminder above is turn-scoped (`clear_at: "next_user_message"`, in beta, with the `mid-conversation-system-clear-at-2026-08-21` header). Tool-loop reminders are the main use of that feature: a new copy is appended after the `tool_result` message whenever the model should see it. Claude Sonnet 5.5 might ignore a reminder that trails every single tool result, so the harness now sends it less often on that model.